What an MCP server's tools return deserves testing under strain. An evaluation question may prompt tools to send back JSON objects or lists large enough to overwhelm the LLM, and it should demand that the LLM understand several kinds of data. Those kinds include URLs and GIDs, IDs and names, timestamps and datetimes, and file IDs, names, extensions and mimetypes. The advice to stress-test tool return values in this way is given in the MCP Server Evaluation Guide of Anthropic's mcp-builder skill, in the anthropics/skills repository.